**Claude and time-based addition**

Claude does not always handle time-based addition well on its own. Time-based addition means adding a period, such as a number of days, to a starting date. The weakness is most noticeable when the calculation looks many days into the future. The Claude Academy course "Claude with Google Cloud's Vertex AI" names this among the limitations that make reminder setting harder than it looks, and its project moves the arithmetic into a custom tool.